**Questions from MCP implementers about SEP-986**

**What standing does SEP-986 have?**
"Specify Format for Tool Names" is a Standards Track proposal for the Model Context Protocol (MCP). Its author is kentcdodds, its creation date is 2025-07-16, and its status is Final. It records the design as accepted and leaves out anything that changed in the protocol afterward. For binding tool name requirements, consult the current MCP specification and its changelog.

**How long can a tool name be under the proposal?**
A name SHOULD have at least 1 character and at most 64, with both ends included. A 64-character name conforms and a 65-character name does not. The reasoning was that this range leaves room for most use cases and still prevents abuse.

**Where would name validation happen?**
SEP-986 suggested registration time. A reference implementation could be built by updating the MCP core library to enforce the validation rules when a tool is registered. Under that approach, existing tools could offer aliases for their new conforming names and emit warnings for deprecated formats.

**What is expected of people who already ship tools?**
Tool authors SHOULD bring both their code and their documentation in line with the new format. The proposal also says that a migration guide SHOULD be made available so implementers have help updating their tool names.

**Does the format add a security concern?**
The proposal lists its security implications as none. It states that standardizing the format of tool names does not introduce new security risks.